**What exactly is Day AI? I came across it in the Claude marketplace and can't tell what kind of product it is.**

Day AI is a CRM (customer relationship management system), and its listing in the Claude marketplace on claude.com calls it an "AI-Native CRM." According to that listing, Day AI takes emails, chats and meetings and transforms them into richly-structured CRM data. The listing adds that this data is stored in an LLM-optimized format, meaning a format suited to large language models, for deep and relevant context retrieval. The marketplace entry offers a Connector, which gives Claude direct access to a user's customer data held in Day AI.